The Claude Security plugin's CI guide gives two precautions for external branches, meaning pull request branches in another repository such as a fork. First, leave GitHub's settings "Send write tokens to workflows from pull requests" and "Send secrets to workflows from pull requests" off. Second, because your own steps before the action also run for an external branch, give each install or sign-in step this condition:

```yaml
        if: github.event.pull_request.head.repo.full_name == github.repository || !github.event.pull_request
```